The Executive Summary is the opening part of the brief produced by /alts-brief, the alternative-investments skill in Anthropic's Claude for Financial Advisors plugin. It runs two or three sentences in plain English on the household's alts picture, including how that picture sits against the IPS (investment policy statement) target, and it goes above the analysis. Where a read, meaning a data pull from one platform, returned nothing, or where the target is unknown, the Executive Summary says so instead of summarizing a picture the brief doesn't hold.